**I'm writing a script that resets every org plugin to its marketplace default. Is the DELETE a harmless no-op on plugins that are already there?**

It will not return success on those plugins. In the Claude Enterprise Plugins API, `DELETE /v1/organizations/plugins/{plugin_id}/installation_settings/{target}` returns `404` when the target holds no setting of its own. A plugin that already inherits its marketplace's default has no organization-wide setting, so the `organization` target gives `404`. A group with no setting on that plugin does the same.

Skip plugins whose `organization_installation_preference_inherited` is already `true`, or list the plugin's installation settings first and delete only those that appear. Keep in mind that member-owned plugins also return `404` from these endpoints. The delete requires the `write:plugins` scope.